**Q: Our Claude Tag bundle is attached at the workspace level, so every channel inherits it, right? Claude still won't use the federated connection in our Slack Connect channel.**

Inheritance doesn't cover that case. In a channel that isn't shared across workspaces in your Enterprise Grid, and that is either in Slack Connect (shared with another company) or has a guest while **How should Claude work in channels with guests** is set to **Channel only**, you must attach the bundle directly to the channel. A bundle inherited from the workspace or the **Slack** page isn't enough, and neither is a channel rule, even one set for these channels.

Describe the connection in the channel's own custom instructions too, because inherited instructions don't apply there. Claude can then use the connection for guests and the other company's people as well.